Shell scripts and hand-written HTTP clients can list the files of one Claude Managed Agents session, provided they state the beta header themselves. The Files API is out of beta, but filtering its listing by `scope_id` requires the Managed Agents beta header. From the `ant` CLI, append a flag to the command:

```bash
ant beta:files list --scope-id "$SESSION_ID" --beta managed-agents-2026-04-01
```

Here `$SESSION_ID` holds the session's ID. Over raw HTTP, the equivalent is to send `anthropic-beta: managed-agents-2026-04-01` with the request.